**Q: I've run sales teams for years, and to me a "stale" deal and a "slipped" deal are basically the same. Does the business-pulse skill treat them that way?**

It keeps them separate. In the business-pulse skill of Anthropic's Small Business plugin, a stale deal is one with no activity in 7 or more days, and it gets flagged. The thresholds file adds a note, `# TODO: owner may prefer 14 days`, so that window is open to adjustment. A slipped deal is an open deal whose close date is in the past, and the skill always flags it. Staleness is about activity, while slipping is about the close date.